# Denied or refused: two different records in a remote session

The Compliance API's remote session transcripts use control blocks (`type: "control"`) to record decisions about tool calls. Two fields explain a negative outcome, and they belong to different events.

**A denial is explained by `reason`.** It appears on a `permission_response`, the answer to a request for permission to call a tool. Nobody answering in time gives `expired`, and nobody being there to ask gives `no_user_present`. A request that could not be shown or answered gives `error`, a rule or setting that refused the call gives `policy`, and a stopped turn gives `stopped`. `other` is also possible. The field is null on an allow and when not known.

**A refusal is explained by `code`.** It appears on a `remote_tool_result`, which records the server refusing a request meant for the user's computer. `no_approval` means no matching approval was found, and `policy_refused` means a policy, setting or limit disallows the request. `trusted_device_required` and `unbound` mean the server did not confirm a trusted device or a linked computer, respectively. `tool_host_no_live_grant`, `bind_surface` and `not_served` mean this route could not carry the request, though the session can have another. `serving_disabled` covers a time when the server was not sending requests, or a canceled request. `invalid_request` and `unsupported_protocol` mean the server could not read it.

**`decision` does not cover both.** On a `permission_response` it is `allow` or `deny`, or null if the server cannot tell what the answer decided. On a `remote_tool_call`, a request the server did send to the computer, it is `allow` when sent as allowed, `deny` when the session reported the call declined, and null otherwise. Every other event has it null, so a filter on `decision` equal to `deny` misses the refusals in `remote_tool_result` blocks.